`Skill(mcp__docs__*)` in the `deny` permission rules of Claude Code blocks every skill from the MCP server named `docs`, including skill commands that a user types. A narrower rule names one skill in the `<server>:<skill>` form, so `Skill(docs:pdf)` in `deny` blocks only that server's `pdf` skill.

```text
Skill(mcp__docs__*)
Skill(docs:pdf)
```

The first form requires Claude Code v2.1.331 or later. Neither deny rule stops normal resource reads from the server, which remain allowed.